A clinic's office manager, Devon, is staring at a monthly budget dashboard on his Mac. His habit is to take a screenshot, find it on the desktop, open Claude and upload it before asking what the figures mean.

On a Mac, quick entry in the Claude desktop app can show Claude the screen directly. Quick entry is the small Claude window that opens over the current app when he double-taps Option. He hovers over a window to send a screenshot of it, or drags to capture only part of the screen. The first time, he chooses Turn on screenshots. Then he can ask, "What do these numbers mean, and which one should I keep an eye on?"

When he has an actual file, such as the budget spreadsheet, he attaches it by dragging it onto the app icon or by opening it with Claude.